**Why does this line in our codebase have `**client.open_telemetry` in it? It looks redundant and I'd like to delete it.**

```python
client.with_options(
    open_telemetry={**client.open_telemetry, "conversation_id": "conv_42"}
)
```

Leave it in. In the Anthropic Python SDK, `with_options()` gives you a copy of the client, and the `open_telemetry` value you pass replaces the previous one completely. Nothing is merged. The `**client.open_telemetry` spread is what carries the client's current OpenTelemetry settings, such as its tracer provider and content mode, into the new dict before `conversation_id` is added. Delete the spread and the copy's option holds only the conversation ID, the value that links several calls into one conversation in traces. The other settings you configured on `client` would no longer apply to calls made through that copy.